**Why does my Access Transparency leaf need a `parent` key when the feed never sent one?**

Nested objects in a transparency log leaf (the log is in beta) have a fixed shape. If the served event carries `resource_details`, the leaf holds an object with exactly `type`, `id`, and `parent`. If it carries `actor`, the leaf holds exactly `type` and `email_address`. Two of those values are constant: `resource_details.parent` and `actor.email_address` are always `null`. So you add the key yourself. This served value:

```json
{"type": "message", "id": "msg_01HXAMPLE12345678"}
```

is written into the canonical JSON as:

```json
{"id":"msg_01HXAMPLE12345678","parent":null,"type":"message"}
```

This applies only when the object is present. An omitted or `null` object becomes a single `null` in the leaf.